Code review at a property management startup turns up three reply builders for the agent that drives its desktop rent ledger: one for text, one for screen captures and one for failures. Each labels its fields a little differently, and the failure builder is missing one.

The computer use tool (`computer_toolset_20260801`, supported by models such as Claude Sonnet 5.5) has a single result shape, so one Python builder covers all three:

```python
result = {
    "type": "tool_result",
    "tool_use_id": block.id,
    "toolset_name": "computer",
    "content": content,
}
```

`block` is the `tool_use` block being answered. `content` is either a string, such as `"typed: 1200"`, or a list of content blocks, such as a screenshot image. The `"toolset_name": "computer"` field belongs on the result of every member call, and that includes error results, which add `is_error` set to `True`.